**Keeping a Claude Skills workload running under request limits**

Retrying with exponential backoff is the first measure for a program whose Skills requests to the Claude API hit a limit. When many files are needed, batch processing is the suggested approach, and an API tier upgrade is worth considering for higher limits. These three suggestions make up the guidance on API rate limiting in the Claude Cookbook notebook "Introduction to Claude Skills" (October 2025, Python SDK, Skills beta).